The round-trip rule in `prefix_diff.py`, the preserved-thinking diff script, lets one multi-model case pass. The conversation goes through a model that doesn't run the prefix check, which the script recognizes by its Claude API ID, and the return request undoes the change made to `system` or `tools`. Outside that case the script doesn't know which models read each other's thinking blocks, so its flags on switches should be confirmed with the probe.